**Why frontline health data resists analysis: the International Rescue Committee's account**

Kristy Crabtree, global lead of technology for programs at the International Rescue Committee (IRC), explained in an interview with Anthropic why health data from frontline facilities is hard to use. Her explanation has three layers.

The first is governance. Ministries of health are organized differently from country to country, some more top-down and some more local. What a ministry decides to track may stay static, or it may change rapidly depending on who leads at the local, subnational or national level. Even inside a single country, Crabtree said, the IRC has no chance of changing all the indicators a Ministry of Health collects, or its means of collecting them.

The second is infrastructure. Problems with electricity, connectivity and resourcing, especially in sub-Saharan Africa, mean that much of the data often goes into a register. A register is a paper notebook holding aggregate numbers from one health facility. Crabtree's sample entry was: "We served four children in the zero-to-two age group with malnutrition treatment." IRC staff visit the facility and transfer the figures to Excel by hand, and they don't have time to develop unique visualizations for each site on a regular, recurring basis.

The third is scale. Crabtree said close to 23,000 healthcare facilities in sub-Saharan Africa have the same problem. Because the data is unique to each facility and could change at any moment, she saw it as the right problem for AI, and the IRC piloted Claude on it in Burkina Faso. In her words, the scale of the data problem made acting on data "insurmountable until AI was an opportunity."